Claude Code cloud sessions, which run Claude Code on a cloud virtual machine instead of your own computer, are available on four plans: Pro, Max, Ultra, and Team. Enterprise has an added condition, because an Enterprise user can run cloud sessions only with a seat that includes Claude Code. Some organizations are excluded for other reasons. Those with Zero Data Retention enabled can't use cloud session features, and those using customer-managed encryption keys (CMEK) can't start cloud sessions.